A graduate student wants to look for flights home from inside Claude. Before adding a travel plugin, he wants to know whether he has to sign up for something, whether that costs money, and whether he will be moving between sites to manage alerts.

For the SlickTrip plugin, connecting asks for a SlickTrip account, and the account is free. He can use Google, Apple or email for it. After that step, search, alerts and saved lists all work right inside Claude.

He uses the Add to Claude button on SlickTrip's marketplace listing, connects with one of the three account options, and then searches and sets alerts in Claude. Buying happens elsewhere: SlickTrip does not sell tickets, and it hands him to the airline's or seller's own checkout.